**What JSON should success and failure look like in Anthropic's example user API prompt?**

The sample REST API prompt in Anthropic's guide "Scaling agentic coding across your organization" shows Claude Code both shapes directly:

```
// Success response format:
{
  "success": true,
  "data": {...},
  "message": "Operation completed successfully"
}

// Error response format:
{
  "success": false,
  "error": {
    "code": "VALIDATION_ERROR",
    "message": "Invalid input provided",
    "details": [
      {
        "field": "email",
        "message": "Email format is invalid"
      }
    ]
  }
}
```

A successful call returns `success: true` along with `data` and `message`. A failed one returns `success: false` and an `error` object holding a `code`, a `message` and a `details` array, where each entry pairs a `field` with its own `message`.